A freelance developer is writing a short notes file for a small reporting tool, and she wants to record the license next to each Python package it uses for reading, generating and rendering documents. Three of those packages are pypdf, reportlab and pypdfium2.

The license information in the PDF skill's REFERENCE.md, found in the research-agent demo of the anthropics/claude-agent-sdk-demos repository, covers all three. It lists pypdf under the BSD License and reportlab under the BSD License as well. The entry for pypdfium2 is different: it reads Apache/BSD License. The same document describes pypdfium2 as a Python binding for PDFium, Chromium's PDF library.

Going by that list, her notes would say BSD for pypdf, BSD for reportlab and Apache/BSD for pypdfium2.